**Q: Our project's settings configure the LLM gateway. I used Claude Code's agent view there, and a background session now fails with "No LLM gateway." What's the fix?**

Put `ANTHROPIC_BASE_URL`, along with its API key or token, in the `env` block of a settings file that a respawned (restarted) session reads. Two files qualify:

* `~/.claude/settings.json`
* `.claude/settings.local.json` in the session's own project

Then restart the session from your shell, using the session ID from the error message:

```bash
claude respawn <id>
```

With the gateway in one of those settings files, you can run the respawn command from any folder.